**Where to diagnose a broken Zoom webhook integration**

Three failures get short diagnoses for developers working with Zoom Webhooks: a signature check rejected with 401 or "Invalid signature", the same event processed repeatedly after timeouts and retries, and an endpoint that fails URL validation in Marketplace. All three appear in a troubleshooting page titled "Common Issues", which belongs to the webhooks skill of the Zoom plugin for Claude. That plugin sits under `partner-built/zoom-plugin` in the anthropics/knowledge-work-plugins repository on GitHub.